**Q: Our OIDC issuer URL isn't reachable from the internet. I figured that rules it out as a federation issuer for the Claude API, since Anthropic has to fetch it. True?**

Only in one configuration. When you register an issuer with the beta endpoint `POST /v1/organizations/federation_issuers`, the issuer URL must be publicly reachable over HTTPS if `jwks.type` is `discovery` and no `discovery_base` is set, because Anthropic then fetches the discovery document from it. Discovery is the default when `jwks`, the field that says how signing keys are obtained, is omitted.

In `explicit_url` mode (keys from a fixed JWKS URL) and `inline` mode (a static key set), Anthropic does not fetch the issuer URL at all. It only matches the URL against the JWT's `iss` claim.